After two companies merged, Henrik, the new head of engineering, found that the teams controlled their feature rollouts with different products. One group used PostHog and another used Optimizely. He wants everything in Spotify Confidence and needs to know whether both sets of switches can be brought over with ready-made help.

Both are covered by the Confidence plugin for Claude Code. The plugin includes dedicated migration skills for moving feature flags, the switches that turn features on or off, from four other platforms: PostHog, Eppo, Statsig and Optimizely. Henrik's teams would use the PostHog and Optimizely skills, started with `/confidence:migrate-posthog` and `/confidence:migrate-optimizely`. Had either group been on Eppo or Statsig, a skill exists for each of those as well. Every migration follows the same three steps of planning flags, planning code changes and executing.